Anyone whose personal Claude account is about to close should run a data export first instead of counting on the one Anthropic emails at closure. That emailed copy can lack some newer chats or messages, and there is no way to rerun it. When its link is expired or fails to open, contacting Support quickly matters: after the account's data is deleted, resending is impossible. In some cases an owner of the person's organization has to make that contact.